**`SELECT pg_terminate_backend(<pid>);` and what it costs**

`SELECT pg_terminate_backend(<pid>);` ends a transaction that blocks the database migration of self-hosted Claude Managed Agents, and that transaction's uncommitted work is discarded. Letting it finish is preferable when you can. A block shows up as repeated migration log lines reading `a migration still waits for {lock}` or `the database ended a migration's wait for {lock}`. Take the `pid` from such a line. For a line without one, apply `pg_blocking_pids(pid)` to the waiting migration's row in `pg_stat_activity`. Run `helm upgrade` again once the migration's Kubernetes Job has finished or failed.